**Delivering a late instruction for one or two cents**

Adding 25 tokens to a cached conversation of 101,000 tokens cost $0.010 USD on Claude Sonnet 5.5, $0.020 USD on Claude Opus 5.5, and $0.026 USD on Claude Fable 5.1 by one route. Editing the system prompt cost $0.25, $0.50, and $1.26 USD on those models, and that edit can also draw a 400 error on the Claude API if the request returns an earlier thinking block. Anthropic measured these in October 2026 as prompt-side, list-price costs of a single request. The cheap route was a mid-conversation system message.